**Q: Checking my math for raw video from the Zoom Meeting SDK on Windows: one frame takes width × height × 1.5 bytes, correct?**

Correct. According to the Meeting SDK Windows reference in the Zoom plugin of Anthropic's knowledge-work-plugins repository, raw video arrives in YUV420 (I420) planar format, which stores a frame as three separate planes named Y, U and V. The Y plane is `width * height` bytes. The U plane is `(width/2) * (height/2)` bytes, and the V plane is the same size as U. Added together, the total is `width * height * 1.5` bytes. For a 1280x720 frame, that works out to 921,600 bytes for Y, 230,400 bytes each for U and V, and 1,382,400 bytes in all.